**Q: So at the end of Anthropic's deal-screening workflow I'd have a single page that I can pass to our partners? That's how a colleague described it to me.**

Your colleague has it right. The final step of the deal-screening skill in anthropics/financial-services produces a one-page screening memo, which the skill describes as "suitable for sharing with partners or an IC quick screen". IC stands for investment committee. The memo comes after fact extraction, the screen against the fund's criteria and the quick assessment. The repository's README adds a general condition: outputs are staged for human sign-off, and you are responsible for verifying them.